`grade` is the field holding a case's score in `results.jsonl`, the results file of the `/claude-api build-eval` workflow for evaluating Claude-powered apps. It accepts three forms: a bool, a number, or a dict of the shape `{metric_id: number}`. An optional sibling field, `explanation`, has the shape `{metric_id: str}` and is meant for judge rubrics, where a model acting as judge does the grading.